**If I edit my published MCP connector's listing in the Claude directory, does it go offline during review?**

No. The live listing stays until the edit is approved.

For an MCP connector, **Published** means it's live in the Claude directory. Once you submit an edit, the status card at the top of the connector's page in the developer portal (claude.ai/directory/manage) says whether that edit is in review.

This applies to a connector that's already published. A connector that is only **Approved** and not yet published behaves differently: editing that listing returns it to draft for another review.